**When a managed Claude Code setting silently fails to apply**

An egress allowlist kept in a managed settings file has no effect by default if an MDM profile is what turns on the sandbox, and Claude Code gives no warning. Anthropic's November 23, 2026 security guide explains why: Claude Code checks server-managed settings first, then MDM or OS policy, then managed settings files, then the HKCU registry, and uses the first that has a policy key. Only a few keys are read from every admin source. To have the admin sources combined, set `managedSourcesBehavior` to `"merge"`.